On 16 June 2026, Dele, an administrator at an accounting practice, switched on the setting that let Claude crunch the spreadsheets that colleagues attached. A few days later he was reviewing his configuration for the next update and needed to know whether that line was still right.

It wasn't. On third-party (3P) deployments, Claude Desktop v1.14271.0 (2026-06-18) made a breaking change: the managed configuration key `chatCodeExecutionEnabled`, added in v1.13576.0 (2026-06-16), became `chatAdvancedFileAnalysisEnabled`. Any managed configuration that set the old key had to be updated, so Dele replaced the old name with the new one.

The purpose stayed the same. The key lets Claude analyze attached files such as spreadsheets and presentations by running code in a sandbox scoped to the session's attachments. It remained off by default, so an administrator who wants this analysis has to turn it on.